`tool_choice` keys the messages span of the cache, according to the commerce-prompt-caching skill in anthropics/commerce-agents, so an entry written under a different setting is one that no `auto` round reads. The reference agents therefore omit the rolling marker, their breakpoint on the newest persisted message, on the capped last round, where `tool_choice` is `none`. On an earlier model (before 5.5) they also omit it on a first round forced by a grounding rule. The system and tool spans still hit in both cases.